**Q: Who is Quentin Durr, and what did he tell Anthropic?**

Quentin Durr left an 18-year banking career to go all in at the growth systems company he co-founded. During the Claude SMB Tour, Anthropic's workshop series for small business owners, he told the team: "I've used AI models for years, but it wasn't until skills and connectors came along that I found real use cases in my actual work." Lina Ochman, Anthropic's Head of U.S. SMB, quoted him in her September 10, 2026 article about the tour, right after noting that many attendees used Claude chat daily but hadn't tried Claude Cowork, skills, or connectors.